Rosalind works in revenue operations at a physician group, and much of her week goes to clearinghouse 835s and eligibility data. While browsing Anthropic's anthropics/healthcare repository on GitHub, home of the Claude for Healthcare plugin, she wonders whether it includes anything her IT team could run on its own machines for those files.

The place set aside for that is the top-level `servers/` directory. Its README describes it as holding the source of customer-hosted MCP (Model Context Protocol) servers: standalone deployables for data that never leaves the customer's network. Clearinghouse 835s and eligibility are the two examples it names, which matches Rosalind's work.

There is nothing for her team to deploy from it at this point, though. The README states plainly, "Nothing here yet." The directory defines where such servers belong, but it currently holds none.